**Q: I assumed a Claude MCP tunnel is created once for the whole organization. Where do I make it, and should I turn on the programmatic access toggle?**

A tunnel belongs to exactly one workspace, so choose the workspace first. In the Claude Console, open the MCP tunnels page at `platform.claude.com/workspaces/default/resources/mcp-tunnels`, pick the workspace you want from the picker in the sidebar, click **New tunnel**, and enter a name.

The toggle depends on how you provision credentials. If you are doing it manually, as the Docker Compose quickstart does, keep **Set up programmatic access** switched off. MCP tunnels on Claude Platform are in research preview, and your Console role needs to be able to manage them.